To count how many client workspaces remain after a spring cleanup, a developer at an event-planning firm requests each known Claude project through the Compliance API and tallies every 404 as "removed". The total looks too good: planners say that some of those projects are still in use.

The tally rests on an inference that fails for one kind of project. Claude's Compliance API does not return every project in the new projects experience. A 404 for such a project therefore doesn't prove that the project is gone, and it doesn't prove that its files are gone either.

For most other resources, a 404 whose message names the resource means that the ID does not exist or was already deleted. The report should record a 404 on a new-experience project as "unconfirmed" and leave it out of the removed count.